"Getting started" is the closing chapter, Chapter 08, of Anthropic's financial services guide to building autonomous AI agents. It looks back over the guide and says that the earlier chapters showed teams using AI agents for three things: automating painful workflows, delighting customers, and staying ahead of compliance requirements. The chapter then makes a claim about the technology involved. In Anthropic's words, "the combination of Claude's intelligence and AWS's infrastructure gives you everything needed to join them," where "you" refers to the financial services teams reading the guide.